**The missing twenty minutes**

After a Wi-Fi outage at a greenhouse, Pieter's monitoring agent reconnected but never heard about the sensor alerts raised while it was offline. His logs show that every delivery arrived with an empty position marker.

This is permitted behaviour in the Model Context Protocol (MCP) Events extension (SEP-3415, created 2026-10-05, status Final). Replay from a cursor, the server's opaque position marker, is optional per event type. A server MAY return `cursor: null` in any delivery: a poll result, a push `notifications/events/event` or `notifications/events/active`, or a webhook payload. The typical reason is an upstream that is push-only and has no addressable history.

Pieter's client MUST NOT try to persist that null value or replay from it. On reconnect or resubscribe it sends `cursor: null`, which starts from now, and accepts that events from the gap cannot be recovered.